**I've done plenty of PE analysis. Surely the alts brief can just rerun IRR with a higher exit multiple for me?**

It won't. The alts-brief skill in the Claude for Financial Advisors plugin excludes recalculated or hypothetical performance, naming requests like "Recalculate IRR assuming a higher exit multiple" and "what will NAV be next quarter" as out of scope. The stated reason is that metrics such as IRR (internal rate of return) are figures the alternatives platform computed, and re-deriving them under different assumptions yields a number no system will stand behind. Claude is told to say that plainly and then offer what the platform's record does show.